Before any work shifts to a new model at Optiver, that model is run against a fixed evaluation suite. The trading firm also keeps its engineers' access to Claude within infrastructure that it already governs. According to Anthropic's customer case study, the engineers get that access through Optiver's model gateway.